**Producing a two-integer schema without writing JSON in Go**

Nobody types the following schema when using the beta tool runner of the Claude Go SDK, which runs tools automatically as Claude calls them:

```json
{
  "type": "object",
  "properties": {
    "a": { "type": "integer", "description": "First number" },
    "b": { "type": "integer", "description": "Second number" }
  },
  "required": ["a", "b"]
}
```

The SDK builds this `input_schema` through reflection over the struct that the tool's handler function accepts. Here that struct is `CalculateSumInput`, whose `int` fields `A` and `B` both have `required` in their `jsonschema:` tags.